ImageMagick handles image manipulation in cloud sandboxes of Claude Managed Agents (beta), through its `convert` and `identify` commands. It is one of three media tools pre-installed in these isolated Linux containers. The others are `ffmpeg`, for audio and video processing, and `tesseract`, for optical character recognition (OCR). The `tesseract` installation comes with English language data. Self-hosted sandboxes do not receive this set.